**Giving sandboxes time to save memory store files**

Sandboxes need time to save their memory store files before the server API key of self-hosted Claude Managed Agents changes. After stopping clients and any workers of your own, wait 2 minutes by default on Docker Compose, or 6 minutes on Kubernetes (31 minutes on 0.15.0 or earlier). Each figure is the sandbox idle time plus 1 minute. If you changed the idle time, read it from `CMA_SANDBOX_MAX_IDLE` in the running release's `.env` for Compose, or from `sandbox.idleTimeout` for Kubernetes.